# One back end, two JWT audiences, one single-use code

A back end that uses Linked billing (a beta feature of Claude Platform OAuth apps on the Claude API, for billing requests to a customer's organization) proves its identity to two different parties. Both proofs are JWTs issued by your identity provider, and each party checks the token's audience.

The first party is federation, through which your operator service account calls the Claude API. Here the JWT must carry the audience of your federation rule. A rule whose audience is blank expects `https://api.anthropic.com`.

The second party is `auth.claude.com`, which receives the JWT as a client assertion, for example when you exchange a customer's authorization code for a connection ID and OAuth tokens. This JWT must have exactly one audience: the **Expected audience** shown on your app's **Client authentication** tab.

Under a blank-audience rule the two values usually differ, so ask the identity provider for one JWT per audience and keep them in separate files:

| Purpose | Variable that names the file |
| --- | --- |
| Federation JWT, read by the SDK and CLI | `ANTHROPIC_IDENTITY_TOKEN_FILE` |
| Client assertion | `CLIENT_ASSERTION_FILE` |

In Python, the exchange loads its assertion like this:

```python
import os
from pathlib import Path

assertion_file = Path(os.environ["CLIENT_ASSERTION_FILE"])
client_assertion = assertion_file.read_text().strip()
```

The authorization code sent alongside that assertion works only once and expires after 5 minutes. Even so, repeating an exchange that timed out does no harm. When the first attempt never arrived at `auth.claude.com`, a second one inside the 5 minutes succeeds. When it did arrive, the second one is answered with `invalid_grant` and nothing changes.